Copying settings from a staging cluster to a production cluster seemed safe to the engineer behind a board game rules helper on Amazon EKS, until the value that tells Anthropic who signs the pods' tokens came up.

That value cannot be copied. In Workload Identity Federation (WIF), pods exchange a Kubernetes-projected token for Claude API access, and the federation issuer is the registered signer of those tokens. On EKS the issuer URL is the cluster's own OIDC issuer, which is unique to each cluster. The AWS CLI prints it:

```bash
aws eks describe-cluster \
  --name <cluster-name> \
  --query "cluster.identity.oidc.issuer" \
  --output text
```

The output resembles `https://oidc.eks.us-west-2.amazonaws.com/id/6FA42E7BFDE8549CB...`. Tokens projected in that cluster carry the same string as their `iss` claim, and the registered issuer URL must match it exactly. The engineer runs the command against production and registers one issuer for each cluster.